**Fixes for the two `does not belong to` errors**

`does not belong to this workspace` and `does not belong to this organization` are 400 errors from fallback credit, a Claude Platform beta in which a refusal's token is redeemed on a retry to another model. Both start with the prefix `fallback_credit_token:`, and each has its own remedy.

- For the workspace error, send the retry from the workspace that got the refusal.
- For the organization error, send the retry with the same credentials as the refused request.

The organization message ends with `this account` on Amazon Bedrock and Claude Models on Google Cloud (Google managed).